In a long conversation on the Claude API, a model that steps in after a refusal gets nothing from the first model's prompt cache, since every cache is tied to a single model. The request's context editing and compaction do still apply to it. If a summary is declined, however, no other model retries it. This is how those features work with server-side fallback, the beta enabled by the `fallbacks` field.